Twelve tools can be sorted by the first word of their names. Three begin with create (`create_field`, `create_records_for_table`, `create_table`), three with list (`list_bases`, `list_records_for_table`, `list_tables_for_base`) and three with update (`update_field`, `update_records_for_table`, `update_table`). The remaining three are `get_table_schema`, `search_bases` and `ping`. Together these 12 make up the tool set shown for the Airtable connector in the Claude marketplace on claude.com.